Someone who opens the Data retention page in the Claude Console and sees no section for customer-managed encryption keys (CMEK) should look at the dropdown menu at the top of the page. The entry to choose there is **Organization**. With that entry chosen, the page shows the section titled **Encryption keys**, provided the user's role includes it and CMEK is turned on for the organization.